**Missing data and missing evidence in the `inspection-to-capa` skill**

An investigation can go wrong when a gap in the records is mistaken for a result. The `inspection-to-capa` skill in Anthropic's Claude for Manufacturing plugin, which takes a quality finding from a nonconformance report (NCR) to an 8D (an eight-discipline corrective-action report), has several rules that address this error.

Two of them concern step 3, the search for earlier occurrences of the same problem. The search can come back empty for different reasons. In one case it ran and found no prior history. The skill tells Claude to say so, and it warns that absence of recurrence is not evidence of a one-off. In the other case the quality document library was unavailable, so nothing could be searched. Claude is then to report "no searchable history available". Silence is ruled out, because a reader takes silence to mean "no recurrence".

The other two rules concern the data that gets correlated. When the sensor export is unavailable, or when it exists but misses the window in which the event happened, the skill instructs Claude to state that. Claude is not to reason from adjacent data as if it were the event.

A subtler gap comes from a scheduled export that stopped without anyone noticing. The resulting timeline has a hole in it, and the skill observes that the hole "looks like an absence of evidence rather than an absence of data." For that reason Claude is told to check the freshness of every export before correlating on it, and to state the coverage window of each source in the evidence appendix, one of the documents that the chain delivers.